Reading every federation rule in an organization through the Claude API may take more than one request. Each response from List Federation Rules (`GET /v1/organizations/federation_rules`) includes `next_page`, which is either an opaque cursor string or null. While it is a string, send it back in the following request to fetch the next batch, and stop once it is null. The query parameter that receives the cursor is `page`. Every request needs an OAuth access token with the `org:admin` scope, since Admin API keys are refused.